**Reading a deployment from the shell**

Someone at a terminal with an Anthropic API key in `ANTHROPIC_API_KEY` and a deployment's identifier in `DEPLOYMENT_ID` can inspect that deployment with a single command. In the Claude Managed Agents beta, a deployment binds an agent to its environment, credentials, initial events and optional schedule.

```bash
curl https://api.anthropic.com/v1/deployments/$DEPLOYMENT_ID \
    -H 'anthropic-version: 2026-10-21' \
    -H 'anthropic-beta: managed-agents-2026-04-01' \
    -H "Authorization: Bearer $ANTHROPIC_API_KEY"
```

The key travels in the `Authorization: Bearer` header, and the Claude API endpoint being called is Get Deployment.